Deciding who is named as an author on a trial's papers, in Anthropic's clinical-trial-protocol skill (life-sciences repository), comes down to four tests. A person contributes substantially to conception/design or to acquiring, analyzing or interpreting data, drafts or critically revises the manuscript for intellectual content, gives final approval of the published version, and agrees to be accountable for all aspects. People from the sponsor can qualify on the same terms. Disagreements go to the steering committee or the principal investigator (PI). These tests are the criteria of the International Committee of Medical Journal Editors (ICMJE).